A piano-tuning franchise set up Claude's link to its appointment server during an early-access period, and the developer now wants to run the standard health checks on it. The first question is whether this MCP tunnel is a research preview tunnel. Its page in claude.ai gives the answer through any one of three signs: a **Beta** badge, a **Beta token**, or the absence of a **Connect tokens** section.

If one of those signs is present, the release matters. The Claude Enterprise tunnel checks, which include searching the `tunnel-client` log for `relay authenticated`, testing with a tool call, and tracing a failed request, apply to such a tunnel only on release 3.0.0 or later. On an earlier release, the developer follows the procedure for upgrading from research preview or contacts the franchise's Anthropic account team.